Consolidating Azure resources is this quarter's chore for the developer of an aquarium-care chatbot built on Claude Platform. His plan is to delete the key in the old vault, generate a fresh one elsewhere, and point the chatbot's workspace at it.

That key is a customer-managed encryption key (CMEK), an Azure Key Vault key that Claude uses to protect the workspace's data, and both halves of the plan fail. Once a key is attached to a Claude Platform workspace, it cannot be detached, and no other key can take its place. Deleting it is worse: Anthropic has no means of recovering the data that the key protects.

Claude Enterprise works the same way at the organization level, where an added key can't be removed or replaced and deletion leaves the protected data unrecoverable. The developer should take this key off the cleanup list and leave it in place.